The alts-brief skill in Anthropic's Claude for Financial Advisors plugin has a labeling rule for cases where more than one alternatives platform (iCapital, Addepar or CAIS) returns data. Claude is to label each figure with the platform it came from instead of merging everything into one undifferentiated list, and must never present a figure from one platform as though it came from another. The skill gives two reasons: the advisor needs to know which system to open to act on a row, and the platforms are not reconciled to each other.